**Q: I thought Claude Academy's API courses were all eight- or nine-hour marathons. Is there nothing I could finish in an afternoon?**

Not all of them are that long. The "Build with the API" group has two short courses alongside the long ones. "Tool use with the Messages API" has 9 lessons and is listed at 1.5 hr. "Introduction to evals" has 4 lessons and is listed at 1 hr. Both include 1 quiz and offer a completion badge, and together they take 2.5 hr. The long courses you are thinking of are the other three in that group: "Building with the Claude API", "Claude with Amazon Bedrock" and "Claude on Google Cloud", which run from 8 to 9 hr.